Suppose a Java service submits a batch of summarization requests to the Claude Message Batches API, which runs Messages API requests asynchronously, and the team then notices a mistake in the prompt. The job can be called off using nothing more than its ID. The Claude Java SDK call for this is `client.messages().batches().cancel(...)`, and its return value is a `MessageBatch` object.

```java
String batchId = batch.id();
MessageBatch result = client.messages().batches().cancel(batchId);
System.out.println(result.id());
```